**Eight unanswered questions, nine markers**

Eight distinct questions went unanswered by the rulebook and inventory when toml 0.10.2's `encoder.py` was ported from Python to TypeScript. Each of the eight was checked and found to be a real gap. The rulebook-guided port, Translation A, recorded them in nine places rather than eight, since the question about ValueError came up two times. These annotations are called SILENCE markers, and the count of 9 was confirmed by the run1-toml difference report in Anthropic's code-migration-kit-with-claude-code, in an adjudication requested by the orchestrator.